**Weekday triage at 9 AM Eastern with no host process**

Every weekday morning at 9 AM Eastern, the cron expression `0 9 * * 1-5` fires a deployment, which in turn starts a Claude Managed Agents session. Nothing on the user's side has to stay up for this to happen, because Anthropic's platform holds the schedule along with the refreshable OAuth credential used to reach Sentry. This is the design of the Sentry triage quickstart, kept in the `managed-agents/sentry` directory of the anthropics/claude-quickstarts repository.